**Where does Anthropic record why a federated login from my Kubernetes pod was denied?**

The deny reason is in the Claude Console, on the authentication history page: `https://platform.claude.com/keys/workload-identity?tab=history`.

You need that page because the API response doesn't carry the cause. When a Workload Identity Federation (WIF) exchange, which swaps the pod's service account token for an Anthropic access token, fails with HTTP `401`, error type `authentication_error` and message `Authentication failed`, that response is opaque. Parsing it more carefully won't reveal anything further.

Read the deny reason first, then troubleshoot from there. On the Kubernetes side, the most common cause is a mismatch in the JWKS, the set of keys used to validate token signatures.